**Q: Sorry if this is basic, but this is my first week on Claude Platform. What is a "beta header" for, and why would a workflow feature need one?**

A beta header is how you get access to experimental features and new model capabilities on Claude Platform before they become part of the standard API.

Dynamic workflows fall into that category. This Claude Managed Agents feature lets an agent write a workflow (a program that runs many agents and combines what they return) and start a run of it. It's in beta on every model, so it comes with a required beta header. The exact value is `managed-agents-2026-04-01`, and it's the one header value that dynamic workflows require.